**I downloaded the scvi-tools skill ZIP. Where do I upload it in Claude Code?**

For Claude Code, the scvi-tools skill (the scVI-Tools skill bundle for single-cell analysis) is installed by unzipping it on your own computer; the upload step belongs to Claude.ai. Create a new folder named `scvi-tools` inside `~/.claude/skills/` and unzip the downloaded file into it. When you are done, the skill's `SKILL.md` file should sit at exactly this path:

```
~/.claude/skills/scvi-tools/SKILL.md
```

Check that location after unzipping. Then start Claude Code and run `/skills` to see whether scvi-tools appears in the list.